Ravi, a team lead, wants to share how Claude Code walked through a tricky deployment bug. He has been dragging his mouse over hundreds of terminal lines and pasting them into a document piece by piece.

The `/export` command replaces that chore. Typed alone in a Claude Code session, it opens a menu with two choices: put the current conversation on the clipboard, or save it as a plain-text file. If Ravi already knows where it should go, he adds a filename, which bypasses the menu and writes the file immediately:

```text
/export deploy-bug.txt
```

One condition applies on Claude Code v2.1.327 or later: the filename must not belong to an existing file. If Ravi exports again later in the conversation, he needs a different name, such as `deploy-bug-2.txt`.